Writing "user data" is not enough to describe an AI system's inputs: the specific fields have to be listed. A generic statement of harm is likewise ruled out in favor of the most realistic worst case if the system is wrong. Alongside these, the assessment notes who is acted on, at what scale, and whether vulnerable groups are in scope. It states whose personal data is involved, whether data leaves the perimeter for a vendor, and whether training used company data, a foundation model or fine-tuning. These requirements come from the default template of aia-generation, in the ai-governance-legal plugin of anthropics/claude-for-legal.